The tres-cost-basis skill in the TRES Finance plugin for Claude Code opens with a step titled "Authenticate and confirm org". In it, Claude is told to call `get_viewer` on the `user-tres-finance` MCP server, passing no arguments. If there is any ambiguity about the organization name, Claude is to confirm it with the user.